**After "redemption temporarily unavailable", should I throw the token away?**

*First week with the Claude API. My retry after a refusal got a 529 about the fallback credit token. Do I strip the token out, and do I have to write my own retry loop?*

Keep it. Fallback credit (beta) lets you retry a refused request on another model without paying twice to cache the conversation, and `fallback_credit_token: redemption temporarily unavailable` only says that the token can't be checked right now. Send the same request with the same token again, within the token's 5 minutes. If you call the API through the SDK, it retries this 529 `overloaded_error` status for you. Once more than 5 minutes have passed, the token has expired and you retry without it.